**Q: A colleague told me that wrapping a filename in backticks doesn't count as linking to it in the Zoom plugin docs. True?**

Your colleague has it right. The required markdown linking rules for the Zoom plugin in anthropics/knowledge-work-plugins say to use real markdown links for local docs. They also say not to use backticks for local doc references if you want those references counted in relationship graphs. Link targets should be repository-relative paths, and machine-local absolute paths such as `/home/your-user/...` should not be committed. One more rule applies when you add a file: every new `.md` file should be linked from at least one parent, index or `SKILL.md` file.